Can someone with broad read access on Claude Platform on AWS retrieve a webhook's signing secret? No. They can view the webhook itself, just as they can view vaults, the organization's telemetry destinations, and the ARNs and metadata of registered encryption keys. Signing secrets, vault credential secrets, destination header values and key material never come back through this access, which is what the `Get*` and `List*` IAM wildcards provide.